Keeping the client's user experience simple is the reason an MCP server cannot ask a user for complex nested structures, general-purpose arrays or answers that rely on other advanced JSON Schema features. The 2026-07-28 Model Context Protocol specification allows only one flat level of string, number, boolean and enum properties, with arrays permitted solely for multi-select enums such as the property below. These limits apply to the `requestedSchema` of a form mode elicitation request.

```json
{
  "type": "array",
  "items": { "type": "string", "enum": ["Red", "Green", "Blue"] }
}
```